Accuracy for one major customer rose from 62% to 90% across hundreds of categories, according to an Anthropic case study, which credits an evaluation approach with helping achieve the gain. The method learns from edits: whenever a support agent changes an AI-generated response, the change is analyzed. All agent responses pass through the system and build up a golden dataset against which model performance is compared. This evaluation system belongs to Assembled, the support operations platform that uses Claude.